### Unpushed commits and file edits in Claude Code cloud sessions

Unpushed commits and file edits are among the things a Claude Code cloud session does not recover after its VM is reclaimed in an Anthropic-hosted environment. Reopening the session from claude.ai/code brings a fresh VM and your conversation history, but not files that existed only on the old VM. If the session can push to a repository, protect future work by asking Claude to commit and push as you go.